How can you tell from the terminal that the setup file for Enterprise Frontier Safeguards (beta) customer-owned storage on Amazon S3 ran correctly? The text to look for depends on the tool. With Terraform, the apply lists outputs such as the bucket's name, the bucket's region, and the ARN of its KMS key, and it ends with `Apply complete!`. With CloudFormation, the deploy command prints the name of your stack together with `Successfully created/updated stack`.